# Worked example: giving a support channel a Claude Tag bundle

An administrator has built a bundle, a set of credentials and domain entries for Claude, and saved its `id` as `BUNDLE_ID`. A new bundle applies nowhere, so she attaches it to her support team's Slack channel with the Claude Tag API, which is in beta for organizations on a Claude Enterprise plan.

Slack shows her the workspace ID `T01ABCD2EFG` and the channel ID `C05HJKL6MNP`. She uses both to look up the channel's Claude Tag `id`:

```bash
curl \
  "https://api.anthropic.com/v1/organizations/claude_tag/slack_channels?slack_workspace_id=T01ABCD2EFG&slack_channel_id=C05HJKL6MNP" \
  -H "x-api-key: $ANTHROPIC_API_KEY" \
  -H "anthropic-version: 2026-10-21" \
  -H "anthropic-beta: experimental-claude-tag-2026-10-21"
```

An empty `data` would mean that the channel has to be set up first. Here `data` holds the `id` `slch_011CZkZmRt4vNq8sHbYw2KdX`, and that value, not Slack's `C05HJKL6MNP`, goes into the attach request:

```bash
curl -X POST \
  "https://api.anthropic.com/v1/organizations/claude_tag/bundles/$BUNDLE_ID/targets" \
  -H "content-type: application/json" \
  -H "x-api-key: $ANTHROPIC_API_KEY" \
  -H "anthropic-version: 2026-10-21" \
  -H "anthropic-beta: experimental-claude-tag-2026-10-21" \
  -d '{
    "type": "slack_channel",
    "slack_channel_id": "slch_011CZkZmRt4vNq8sHbYw2KdX"
  }'
```

She stores the `id` that this request returns, because `DELETE /bundles/{bundle_id}/targets/{id}` needs it to detach the bundle later. A `GET` on `/bundles/{bundle_id}/targets` would list every channel and workspace that the bundle is attached to.

To confirm the outcome, she opens a new thread in the support channel and asks `@Claude what can you access from this channel?`. From this point, anyone who can work with Claude in that channel can have Claude use the bundle's credentials, which is why each secret should carry only the access that Claude needs.